A developer who adds a Model Context Protocol (MCP) server to a Claude Code plugin has to decide how that server will authenticate, and the choice should fit the use case and security requirements. The options include OAuth handled automatically, Bearer tokens, API keys, custom headers, environment variables passed to a stdio server, and headers generated by a helper script. All of them are described in `references/authentication.md`, part of the mcp-integration skill in the plugin-dev toolkit of the anthropics/claude-plugins-official repository.